Claude Fable 5.2, working alone with one session per corpus part, scored highest on Anthropic's internal defect-search benchmark on Claude Managed Agents, in runs made before its release. Its mean F1 and cost per run were 0.866 and $357 at `low` effort, 0.877 and $378 at `medium`, and 0.909 and $563 at `high`. At each of those levels it scored above Claude Opus 5.5 alone at both `medium` and `high`, for 1.5 to 2.8 times the cost.